# Worked example: connecting remote MCP servers to Claude Code

Priya wants to hand Claude Code requests that span several systems, such as "Add the feature described in JIRA issue ENG-4521 and create a PR on GitHub" or "Check Sentry and Statsig to check the usage of the feature described in ENG-4521." Requests like these need MCP (Model Context Protocol) servers for the tools involved. With the right servers, Claude Code can likewise query a PostgreSQL database, apply Figma designs posted in Slack, and create Gmail drafts.

**Finding servers.** She opens the Anthropic Directory at claude.ai/directory and browses its reviewed connectors. Since those connectors share Claude Code's MCP infrastructure, `claude mcp add` accepts any remote server listed there.

**Checking trust.** For each candidate she verifies that she trusts it before connecting, knowing that servers which fetch external content bring prompt injection risk.

**Adding a server.** She uses HTTP, the recommended option for remote servers and the most widely supported transport for cloud-based services. The command takes a name and a URL in the form `claude mcp add --transport http <name> <url>`. Her first connection is Notion:

```bash
claude mcp add --transport http notion https://mcp.notion.com/mcp
```

**Adding a server that needs a token.** Her team's own MCP endpoint authenticates with a Bearer token, so she supplies an `Authorization` header with `--header`:

```bash
claude mcp add --transport http secure-api https://api.example.com/mcp \
  --header "Authorization: Bearer your-token"
```

She repeats the same pattern for each remaining remote HTTP server, changing the name, the URL, and the header where one is required.